Add-ons that a site reliability engineer relies on have stopped appearing in Claude Code. She runs `claude plugin list` and reads that her team's marketplace `is added but ignored`, followed by `Its git URL can't be used:` and a reason.

A marketplace is a catalog Claude Code installs plugins from, and its entry in `~/.claude/plugins/known_marketplaces.json` records where the catalog came from. This sentence means the recorded source URL is one Claude Code refuses to clone or fetch from. The sentence `Its URL can't be read as an https:// or http:// address` has the same meaning. Either way, the marketplace and its plugins stop loading.

She removes the entry in her shell:

```shell
claude plugin marketplace remove team-tools
```

Next she adds the marketplace again from a supported source or a local path, and reinstalls its plugins, which the remove command uninstalls.